The runway estimate on the credit panel of the Claude for Government Analytics page (Self-managed tiers view only) says roughly how many days of credits remain at the account's 7-day pace. That pace is the average daily spend of all the account's active organizations combined over the trailing 7 days. The estimate accounts for any upcoming expiry that the panel shows. When it reads "until your credits expire", the remaining credits will expire before they are all spent.